# Briefing: Compliance API session transcripts leave beta

**What changed.** Anthropic's changelog on claude.com announced that "Compliance API session transcripts are now out of beta." In practice, the session endpoints of the Compliance API became generally available for two kinds of session: those in Cowork and those in Claude Code. The changelog gives the purpose of the change: audit and governance teams can now build on these endpoints "as a stable part of their process."

**Who it concerns.** The entry is filed under the Enterprise account type, and under two departments, Security and Legal.

**What remains in beta.** General availability was announced only for Cowork and Claude Code sessions. The Compliance API's local session endpoints return further transcripts, and that additional coverage is in beta for Enterprise organizations. It includes:

- Claude Science sessions
- Claude for Microsoft 365 sessions in Excel
- Claude for Microsoft 365 sessions in PowerPoint
- Claude for Microsoft 365 sessions in Word
- Claude for Microsoft 365 sessions in Outlook

**How access works.** An organization retrieves session transcripts with the Compliance Access Key that it already has. The scope to use with that key is `read:compliance_user_data`.

**Summary of status.** Cowork and Claude Code transcripts from the Compliance API session endpoints are generally available. Claude Science and Claude for Microsoft 365 transcripts from the local session endpoints are in beta for Enterprise organizations.